A game writer has a quest script due and an open question: should AI touch it at all? She is working through Claude Academy's "AI Fluency for Creative Work" course, has just finished writing out her practice and her standards, and wonders when they will meet a real decision.

That happens in the following lesson. The Description and Discernment lesson leaves her with two things, a described practice and explicit standards, which together form a toolkit. The lesson after it points that toolkit at an actual decision about one real piece of work: whether AI belongs, where it belongs, and what responsibilities follow. Her quest script could be that piece, and the description and standards she wrote in the Practice Articulation Workbook exercise are what she brings to it.